A backend developer at a tutoring company turned on caching for long lesson prompts sent to the Claude API. He wants to know how much input is now read from the cache, and how often the tutor searches the web, without adding counters to his application.

His team's existing integration with the legacy Messages usage report, `GET /v1/organizations/usage_report/messages`, already receives these numbers. Every usage item reports `uncached_input_tokens`, `cache_read_input_tokens`, `cache_creation` (input tokens for cache creation), `output_tokens` and `server_tool_use.web_search_requests`, the number of web search requests made. An excerpt of one item:

```json
{
  "cache_creation": {
    "ephemeral_1h_input_tokens": 0,
    "ephemeral_5m_input_tokens": 0
  },
  "cache_read_input_tokens": 200,
  "output_tokens": 500,
  "server_tool_use": {
    "web_search_requests": 10
  },
  "uncached_input_tokens": 1500
}
```

Here 200 input tokens came from the cache and 1500 were uncached. A new integration should use `GET /v1/organizations/analytics/usage` instead.